**Q: Our team runs several Google Cloud data services, and I'd like to know which ones Data Agent Kit Starter Pack names for workflow orchestration before I try it. Which are they?**

Four services are named: BigQuery, Spanner, BigLake and Dataproc. The Claude marketplace listing for the Data Agent Kit Starter Pack plugin says that its skills orchestrate end-to-end workflows across those four Google Cloud services.

Orchestration is one of several jobs the listing assigns to the plugin, which is a specialized suite of skills for data engineers on Google Cloud. The others are architecting data pipelines, transforming data with dbt, and writing Spark and BigQuery SQL notebooks. If your team's workflows span BigQuery, Spanner, BigLake or Dataproc, they involve services that the listing explicitly includes.